**HTTP 400 responses from the Claude API's organization invite endpoints**

HTTP status 400 is shared by all four errors that Anthropic documents for organization invitations in the Claude API, so the status alone does not identify which one occurred. The `error_code` value distinguishes them. It is one of `already_member`, `cannot_invite_emails_with_unverified_domains`, `email_domain_not_allowed` or `invite_already_exists`. These are the documented error codes of the Invites resource, found under `/v1/organizations/invites`.